**Code review question: does it matter whether `send` or `stream` comes first for a Claude Managed Agents session in Rust? I assumed the stream starts from the beginning of the session.**

It matters, and that assumption is wrong. A Managed Agents (beta) event stream carries only events that occur after you open it, so sending first can cost you whatever happens in the gap. Open, send, then read:

```rust
use anthropic::types::beta::sessions::events::{
    BetaManagedAgentsEventParams as UserEvent,
    BetaManagedAgentsStreamSessionEvents as Event, EventSendParams,
};

let events = client.beta().sessions().events();
let mut stream = events.stream(&session.id).await?;
let turn = UserEvent::user_message("Run the test suite");
events.send(EventSendParams::builder().session_id(&session.id).events([turn]).build()).await?;

while let Some(event) = stream.try_next().await? {
    match event {
        Event::SessionStatusTerminated(_) => break,
        _ => {}
    }
}
```

This skeleton still needs arms for messages, tool calls and idle events. Keep the `_ => {}` arm for event types you don't handle.